A postdoc in a developmental biology lab has just received data from an experiment that measured gene expression and open chromatin in the very same cells. She wonders whether one model can analyze both readouts together instead of treating them as two unrelated experiments.

Anthropic's bio-research plugin, published in the knowledge-work-plugins GitHub repository, has a guide for this. Its scvi-tools skill includes a reference file, `multiome_multivi.md`, that covers joint RNA and ATAC-seq analysis of multiome experiments with MultiVI. Multiome data means simultaneous RNA-seq and ATAC-seq from the same cells, which is exactly what she has. MultiVI is a deep generative model built for analyzing that kind of data. The reference walks her from loading and preparing both modalities through training the model, clustering on the joint representation, imputation and differential analysis.